**How much warning Claude 1 and Instant users received**

Claude 1 and Claude Instant developers learned of the upcoming retirements on September 4, 2024, when Anthropic notified them. The models were retired on November 6, 2024, which left roughly two months to migrate. That gap is in line with Anthropic's practice of giving at least 60 days' notice before retiring a publicly released model. These dates hold for Anthropic-operated platforms, including the Claude API.